Overriding the configuration of one tool inside a toolset, in Anthropic's beta Managed Agents API, is expressed with one of eight per-tool types, such as `BetaManagedAgentsBashToolConfigParams` for bash, `BetaManagedAgentsEditToolConfigParams` for edit or `BetaManagedAgentsReadToolConfigParams` for read. Their union is named `BetaManagedAgentsAgentToolConfigParams`. The configuration for a specific agent tool has its own set of eight types, including `BetaManagedAgentsBashToolConfig`, `BetaManagedAgentsEditToolConfig` and `BetaManagedAgentsReadToolConfig`, and that union is called `BetaManagedAgentsAgentToolConfig`.